**Q: If we put an AGPL component in its own microservice behind an API, we've isolated the copyleft, haven't we?**

No, according to the `oss-review` skill in the ip-legal plugin of Anthropic's claude-for-legal repository. A network API call does not trigger copyleft for most licenses, but AGPL is different: its network-interaction clause means that serving the software over a network is distribution. In a microservices architecture, an AGPL component behind an API still triggers. The skill also treats AGPL's "interacts over a network" wording as untested in court and routes such questions to an attorney.

MPL works on a narrower basis. Its copyleft is file-scope, so only the modified files carry it, not the whole work, and the check is whether any copyleft files were modified.